**You sent one tag and got two back**

Suppose a claude.ai project already has `team` set to `research`, and an update through the beta Admin API for Claude Enterprise project tags names only `cost_code`. The reply still shows both labels, because it describes the project's complete state after the change:

```json
{
  "type": "project_tags",
  "claude_project_id": "claude_proj_01KGp4eZNug9ri4kE35RSppq",
  "tags": {
    "cost_code": "CC-4410",
    "team": "research"
  }
}
```

This is the `project_tags` object. With the Python SDK result stored in a variable called `project_tags`, the pairs are read with `for key, value in project_tags.tags.items()`.